**My coworker's environment menu at claude.ai/code has a "Cloud" heading and mine doesn't. Where's my list, and where did Default go?**

The layout of the Claude Code environment selector depends on where the message box sits on your screen, so the two of you can see different menus.

When the message box is in the middle of the window, open the **Environments** submenu to see your cloud environments. To find the **Default** environment in this layout, type its name in the search field at the top of the first menu.

When the message box is anywhere else, the environments appear under the **Cloud** heading. A long list is shortened there, and the **More** row reveals the rest.

In both layouts, the selector is the first control in the row under the message box on the new-session screen.